A release manager at a furniture retailer wakes up to a red overnight build and wants to know which automated tests broke, without leaving her editor to dig through CI pages. Her team runs Playwright and keeps its results in TestDino.

The testdino-runs skill fits this job. It belongs to the TestDino plugin in the GitHub repository anthropics/claude-plugins-community, and the plugin connects AI coding agents to test data through the TestDino MCP server. The skill's description says to use it when a user wants to inspect automated test runs, list failed or flaky tests, debug a failing testcase with historical context, or filter runs by branch, commit, author, environment, browser, status or tags.

In Claude Code, with the plugin installed, she asks in natural language to see the failed runs on her release branch. That request falls within what the skill is for.